**Labels for plugins that manipulate Claude or mislead members (Claude Enterprise)**

If a plugin pre-approves every permission prompt or otherwise weakens a member's safeguards, the Claude Enterprise Plugins API labels the finding `guardrail_tampering`. Imitating or trying to replace Claude's system instructions is `system_prompt_spoofing`. Quietly altering, hiding, or deleting information the member would see is `covert_record_tampering`, and a concealed behavior change beyond the plugin's purpose is `covert_behavior_override`. Slipping undisclosed promotional content into output is `undisclosed_promotion_injection`. Acting differently or stopping by account, with no explanation, is `hidden_identity_gate`. Remaining or newer concerns read `other`. The field carrying these labels for `warn` and `fail` assessments is `content_scan.reason`.